Resy, a restaurant reservation plugin on the Claude marketplace, starts from a user's description of what they are looking for. According to the listing, the user can then instantly browse top restaurants, check availability in real time, and secure a table in seconds. The listing names two kinds of occasion as examples of when it applies: a last-minute dinner and a special night out.